**Decision guide: controlling the cost of knowledge graph extraction with Claude**

Extraction is the high-volume stage of a knowledge graph pipeline, where entities and relations are pulled out of each document. The Claude Cookbook's Python pipeline makes one structured-output call per document, and that call does the work of both a trained named-entity recognizer and a trained relation classifier. A Pydantic schema stands in for training. Four questions shape the bill.

**Which model should extract?** The pipeline assigns extraction to Haiku (`claude-haiku-5-5`), which is cheap enough for large corpora, and keeps Sonnet (`claude-sonnet-5-5`) for resolution and summarization.

**Do the schema and instructions stay the same across documents?** If so, use prompt caching. Cache the system prompt and the schema, so that only each document's text is billed at full price. The saving depends on those parts staying fixed.

**Can the results wait?** A job that tolerates up to 24 hours belongs on the Message Batches API, which takes 50% off. A job that needs its results sooner does not meet that condition.

**Is the quality acceptable for the price?** Measure it against hand-labeled data. In the sample run published March 23, 2026, `claude-haiku-5-5` extracted no wrong entity names on the two labeled documents but left many out. "Apollo 11" scored P=1.00, R=0.64 and F1=0.78, while "Neil Armstrong" scored P=1.00, R=0.38 and F1=0.55. Merging name variants in the resolution step did not change recall on either one.

| Situation | Choice |
|---|---|
| Large corpus | Haiku for extraction |
| Fixed schema and instructions | Prompt caching |
| Up to 24 hours of slack | Message Batches API |